Some Model Context Protocol (MCP) servers demand authentication, and Claude's Messages API can reach them with an OAuth Bearer token. The token travels as a string inside the server's definition, and a server that needs no token can be defined without it. In Python:

```python
mcp_servers=[
    {
        "type": "url",
        "url": "https://example-server.modelcontextprotocol.io/sse",
        "name": "example-mcp",
        "authorization_token": "YOUR_TOKEN",
    }
]
```

The optional field that holds the token in the beta MCP connector is `authorization_token`.